**Exact settings for reproducing Claude's one-call calendar example**

To reproduce the single tool call from Anthropic's tool use tutorial in Python, use the model `claude-opus-5-6`, a `max_tokens` of 1024, a list containing the `create_calendar_event` definition, and a tool choice of type `auto` with `disable_parallel_tool_use` set to `True`.

```python
client.messages.create(
    model="claude-opus-5-6", max_tokens=1024, tools=tools,
    tool_choice={"type": "auto", "disable_parallel_tool_use": True},
    messages=[{"role": "user", "content": request_text}],
)
```

`request_text` stands for the user's scheduling request. All of these values are arguments to the SDK method `client.messages.create`.